A team on Google Cloud that wants fine-grained control over its prompts to Claude will meet two labels, Anthropic managed and Google managed. Picking one label over the other does not change whether the Messages API, Claude's direct prompting interface, is offered: it is available for all models under both. The labels identify the two forms of a product named Claude Models on Google Cloud.